Dev builds tools for a market research firm. His agent spends an afternoon studying competitors, but when an analyst opens a new session the next morning it repeats the same reading. His workaround has been to write a recap by hand after each run.

The memory tool in Anthropic's API removes that chore. The Claude Cookbook on context engineering, published March 20, 2026, describes persisting agent knowledge across sessions by implementing a file-backed memory handler, which is code that keeps the agent's notes in files. Dev writes the handler, and the model drives it itself, so he no longer composes the notes. A second session then picks up where the first left off.

He still has a say in the content. He can guide what the agent writes to `/memories`, for example by asking it to record competitors covered and questions still open.